A furniture maker hired a freelancer to write tests for its Claude-powered assembly helper. The in-house developer has skimmed the test questions, finds them sensible, and considers the tests reviewed.

Questions are one third of the review. Before hill-climbing, the repeated cycle of running an eval and changing the app, the `/claude-api hillclimb` flow audits three parts of the eval:

- the cases, meaning the fixed prompts that the app is tested on
- the runner, the script that executes those cases and records results
- the grader, which scores each output

An eval made outside the `/claude-api build-eval` flow has not been through these checks, and the freelancer's suite falls in that group. The developer still needs the runner and the grader audited, along with a proper pass over the cases, before relying on the helper's score.